A developer at a fitness startup is setting up a workout-plan agent on a laptop whose tools were installed long ago, and her company uses Claude Platform on AWS. She needs to know what must be in place before syncing her definition files.

The file-based setup for Claude Managed Agents, Anthropic's hosted agent service, uses `ant apply` and expects `ant` CLI version 2.18.0 or newer. She checks with:

```sh
ant --version
```

If the CLI is missing or older, she installs or upgrades it. On Claude Platform on AWS she sets `AWS_REGION` and `ANTHROPIC_AWS_WORKSPACE_ID` in place of running `ant auth login`.

Should the CLI be impossible to install, the SDK offers a fallback. A script calls `environments.create()`, then `agents.create()`, and she saves the resulting IDs. It carries the label `# ONE-TIME SETUP - run once, save the IDs`.